# Troubleshooting skills and plugins in Claude's directory

These entries cover Claude's unified directory, where skills, connectors and plugins are browsed and installed from the Customize area of Claude or Claude Desktop.

**A colleague shared a skill with me, but it isn't in the directory.**
This is expected. Skills and plugins that a colleague shares with you directly never appear in the directory; they go straight to your skills list. For a directly shared plugin, look under "Shared with you" in Customize > Plugins.

**I'm looking for a skill that my whole company can use.**
On Team and Enterprise plans, open the "Your organization" tab of the Skills directory. It lists skills available to everyone in the organization, and these come from two places: skills that owners have provisioned centrally, and skills that colleagues have published to the organization.

**I can't delete an organization skill from my list.**
Skills in the "Your organization" tab on Team and Enterprise plans can't be fully deleted from your list. Removing one from the directory is something only an organization owner can do, so take the request to an owner.

**I can't edit a skill that I installed.**
Directory skills are view-only, which means you can use them but can't change their contents. The way around this is to download a copy, make your changes to it, and upload the result as your own skill.